**Q: Which redirect URI goes in our Entra app for Microsoft sign-in with Claude for Microsoft 365, and is there any downside to adding it?**

In the Entra app registration, add a Single-page application platform with this redirect URI:

```text
brk-multihub://pivot.claude.ai
```

There is a risk. Another Claude organization that a member authorizes can request that member's tokens from any of your Entra apps that has this URI, and send them to its own address. This covers ID tokens, and access tokens for Azure AI or other APIs that the app has consent for. Tenant restrictions, which block organizations that you don't allow, limit this only for traffic through your proxy. Restrict sideloading before adding the URI, since a sideloaded manifest can also request tokens.